# Questions and answers: Covered Models, data retention, and Claude Code under the BAA

**What retention do Anthropic's Covered Models need?**
Covered Models require 30-day data retention.

**Can an organization with zero data retention use them?**
Generally no. With zero data retention (ZDR) enabled, Covered Models aren't available. The exception is an organization for which Anthropic has expressly authorized it.

**Can members use Covered Models in Claude Code and Claude Cowork under Anthropic's Business Associate Agreement (BAA)?**
Yes, on a HIPAA-ready Enterprise plan where the HIPAA configuration has been applied to Claude Code (local mode) and Claude Cowork (local mode). Members can then use Covered Models in both products under the BAA. Local mode describes a session on the member's own computer, in the terminal, in the Code tab of Claude Desktop, or in Cowork in Claude Desktop.

**Who applies that configuration, and is accepting the BAA enough?**
The organization's Primary Owner applies it. Activating HIPAA compliance and accepting the BAA brings eligible Claude Enterprise features under the agreement, but the two local-mode products need the HIPAA configuration applied to both of them as well.

**The organization has ZDR for Claude Code. Does that matter?**
It does. As long as the organization has ZDR for Claude Code, Claude Code can't use Covered Models, unless Anthropic has given that organization express authorization.